**Quick one: should I rename files before uploading them to a Claude project?**

If their names are generic, yes. Documents in a Claude project's knowledge base, the collection of uploaded files Claude references across the project's chats, should have descriptive names. "Q4-2025-Sales-Report.pdf" is a better choice than "report.pdf": the first states the quarter, the year and the subject, while the second says almost nothing about its contents. A descriptive name also gives you something clear to point to later, since mentioning a specific document by name in a question helps Claude focus its search of the project's files.